**A friend told me Claude Code started out with web search and everything else came later. How did its web access really develop?**

The order was the reverse, with search arriving last of these three steps:

- Version 0.2.53 (April 2, 2025) added a web fetch tool, which let Claude view URLs that the user pasted in.
- Version 0.2.70 (April 17, 2025) made network commands like `curl` available for Claude to use, and let Claude run multiple web queries in parallel.
- Version 0.2.105 (May 8, 2025) gave Claude the ability to search the web.

Fetching a pasted link therefore predated web search in Claude Code by more than a month.